The earnings-analysis skill's workflow, in Anthropic's GitHub repository anthropics/financial-services, opens with a critical warning about stale data. It calls using outdated earnings data "the #1 mistake in earnings analysis." Its reasoning is that training data is outdated, so it tells Claude never to use earnings data from training, not to rely on its knowledge cutoff, and to search actively for and retrieve the most recent earnings materials.